A technical lead is splitting work between two engineers on a Windows video product. One will pull media out of sessions and the other will push media in, and each needs to know which examples to study and what data format to expect.

The samples guide in the Zoom plugin for Claude sorts six Zoom Video SDK Windows samples into two groups. The raw data capture group has VSDK_getRawVideo (remote video to YUV420 frames), VSDK_getRawAudio (session audio to PCM samples) and VSDK_getRawShare (screen share to YUV420 frames).

The raw data injection group runs the other way: VSDK_sendRawVideo turns YUV420 frames into a virtual camera, VSDK_sendRawAudio turns PCM samples into a virtual mic, and VSDK_sendRawShare turns YUV420 frames into a screen share. In both directions, video and share content use YUV420, while audio uses PCM.